**Recipe: ask Claude to name its data after each lookup (Python)**

*Use this when* the default behavior of the Claude Python SDK's beta tool runner falls short. By default it appends each assistant message and its tool results after a tool-call turn. Adding a message of your own is one reason to take over that history. Discarding a response to resend it and hand-building a tool result are the others.

*You need* a client and a tool, here `get_weather`, defined with the `@beta_tool` decorator.

```python
runner = client.beta.messages.tool_runner(
    model="claude-opus-5-6",
    max_tokens=1024,
    max_iterations=10,
    tools=[get_weather],
    messages=[{"role": "user", "content": "Is Lisbon warmer than Oslo today?"}],
)

for message in runner:
    if message.stop_reason != "tool_use":
        continue
    tool_response = runner.generate_tool_call_response()
    if tool_response is not None:
        runner.append_messages(
            message,
            tool_response,
            {"role": "user", "content": "Say which lookup each figure came from."},
        )
```

*Method.* Skip every message that didn't stop for `tool_use`. For the rest, compute the tool result, then append the assistant message, the result and your follow-up in a single call.

*Common ways to spoil it.* Appending only the follow-up loses the turn, since the runner adds nothing in an iteration you have taken over and the validity of the conversation rests on your code. Appending on every message is the second error: state has to be changed conditionally, so that Claude's final answer, which has no tool calls, can end the loop. Omitting the bound is the third. Here `max_iterations=10` caps the run, and TypeScript uses the same name. C# and PHP call it `maxIterations`, Java `.maxIterations()`, and Go `MaxIterations`.